An item claimed by a worker still counts toward queue age until the worker acknowledges it, just like an item nobody has claimed. Self-hosted Claude Managed Agents (beta) reports the timestamp of the oldest such item in its queue stats. When there is none, expect `""` in Go, `Optional.empty()` in Java, `nil` in Ruby, `None` in Python and Rust, and `null` in JSON. The field is `oldest_queued_at`, spelled `oldestQueuedAt` in Java and PHP and `OldestQueuedAt` in C# and Go.